**Four misconceptions about fallback clauses in Claude API error handling**

A fallback clause is the broad clause near the end of a catch chain, naming a base class so that it handles what earlier clauses did not.

**"`APIStatusError` exists in every Anthropic SDK."** Python and Ruby offer it next to `APIError`, but TypeScript has only `APIError`. PHP's base classes are `APIStatusException` and `APIException`. Java uses `AnthropicServiceException`, and C# uses `AnthropicApiException`.

**"In Python, the status fallback also covers a dropped connection."** Placed after `anthropic.NotFoundError` and `anthropic.RateLimitError`, the clause `except anthropic.APIStatusError as e:` handles any other non-2xx HTTP response from `client.messages.create(...)` and provides `e.status_code` and `e.message`. A network failure before a response needs its own `except anthropic.APIConnectionError` clause.

**"Each language needs its own ordering."** Ruby, Java, C# and PHP share one sequence: the not-found class for a 404, the rate-limit class for a 429, and then a base class. That base is `Anthropic::Errors::APIStatusError` in Ruby, `AnthropicServiceException` in Java, `AnthropicApiException` in C# and `APIStatusException` in PHP. The Go and Rust SDKs are the exceptions and do not use this chain shape.

**"C# offers nothing between one status and everything."** All 4xx classes in the C# SDK, including `AnthropicBadRequestException` and `AnthropicNotFoundException`, also inherit from `Anthropic4xxException`. A 429 is a 4xx status too, so the rate-limit clause has to come before the group clause:

```csharp
try { /* call the Claude API */ }
catch (AnthropicNotFoundException) { /* 404 */ }
catch (AnthropicRateLimitException) { /* 429: back off and retry */ }
catch (Anthropic4xxException) { /* other 4xx */ }
catch (AnthropicApiException) { /* base class */ }
```